**Blocking or observing a model change**

Resuming a Claude Code session can restore its model without anyone asking, and that counts as a model change. A hook that should run after the session's model changes, whether the change was requested or made by Claude Code itself, belongs under `PostModelSwitch`. Refusing a change takes an earlier event. For switches asked for by the user or by a client, `PreModelSwitch` runs before they are applied and is able to stop them.